Two of the drafting notes in the `/written-consent` skill, from the corporate-legal plugin in Anthropic's claude-for-legal repository, concern signatories and exhibits. On signatories, Claude is told not to write just "officers" if a specific officer needs authority for a specific thing, and to name that officer. On exhibits, any document that the board is approving should be attached as an exhibit and referenced in the resolution. The notes add: "The consent is only as useful as its specificity."